**Briefing: what to ask before answering a Zoom Video SDK question**

Anthropic's knowledge-work-plugins repository on GitHub contains a partner-built Zoom plugin, at `partner-built/zoom-plugin`, which helps Claude plan, build and debug Zoom integrations. Its video-sdk skill carries a reference file titled "Forum-Derived Top Questions (Video SDK)". The file is meant to be used as a checklist of the things developers keep asking about the Zoom Video SDK.

The checklist opens with "Fast Routing Questions (Ask First)", a short intake to complete before any answer is given. It has four items.

1. **Platform.** Is the app on Web, React Native, Flutter or Linux?
2. **UI style.** Does it use the UI Toolkit or a Custom UI?
3. **Product.** What is the developer building? The examples listed are a 1:1 call, a group session, an audio-only room, screen share and recording, and the list is open-ended.
4. **Inputs.** Which of these values does the developer have: `sdkKey`, `sdkSecret`, `topic`, `userName`, `password` and the signature?

One input carries a condition. `sdkSecret` is marked "server only", and the reference repeats the point under its heading on signatures, which it labels a common failure point. Signatures for the Zoom Video SDK must be generated server-side, and `sdkSecret` must not be shipped to clients. If a developer's answer to the inputs question shows the secret sitting in client code, the app already breaks that rule.